Someone at a pet-grooming booking app deleted the output-token line from a settings file, reran the Python sync job, and found the Claude workspace's old cap still in place.

The Claude Rate Limits API treats an unnamed limiter type as "keep what is there". To return to the organization's value, the workspace update must name the type and give it `"value": null`, written `None` in Python. That clears the override, meaning the limit stored on the workspace itself.

```python
import anthropic

client = anthropic.Anthropic()

client.organization.workspaces.rate_limits.update(
    "rlt_01NwFawrTvAijwqn8AjKVBPS",
    workspace_id="wrkspc_01JwQvzr7rXLA5AGx3HKfFUJ",
    limits=[{"type": "output_tokens_per_minute", "value": None}],
)
```

The sync job can send this for each removed line without checking first, because clearing a limiter type that has no override changes nothing. The default client reads the Admin API key from `ANTHROPIC_API_KEY`. The change takes effect within about an hour, and workspace updates aren't available on Claude Platform on AWS.